# Troubleshooting: a Claude Code login key is not taking effect

**Symptom.** You changed `forceLoginOrgUUID` or another login key in the claude.ai admin console, and a managed machine does not follow the new value.

**Cause 1: the machine has an MDM policy or managed settings file.** On such machines Claude Code takes login keys from that policy or file, even when remote settings set the same key. Admin console settings are remote settings, so they lose here despite ranking highest for most keys. Put the login keys in the MDM policy or file.

**Cause 2: the key is in the file, but an MDM policy also exists.** When Claude Code would select the MDM policy over the managed settings file, it ignores login keys in the file. Setting `managedSourcesBehavior` to `"merge"` does not change that. Move the keys into the MDM policy.

**Cause 3: the key has no remote fallback.** What happens to a remote value on these machines depends on the key:

- `forceLoginOrgUUID`, and `forceLoginMethod` set to `"claudeai"` or `"console"`: if the policy or file omits either key, the remote value applies.
- The gateway login keys: a remote value is not used for the gateway sign-in.
- `allowedAdminConsoleOrgUUIDs`: a remote value is ignored.

**Mixed client versions.** Until every client runs v2.1.299 or later, set `forceLoginOrgUUID` and `forceLoginMethod` in server-managed settings from claude.ai as well as in the policy or file.